**Changed a tag, but the Compliance API still shows the old value**

*A user updated the cost code on her local Cowork session. The `tags` object hasn't changed, and I see nothing in the Activity Feed either. Bug?*

Both observations are expected. For local Claude Code and Cowork sessions in eligible Claude Enterprise organizations, `tags` reflects whatever tags accompanied the session's latest retained Claude API call. Her new cost code shows up only once the session makes its next call.

The Activity Feed won't help, because it doesn't record tag changes on local sessions. To stay current, poll the local session list (`/v1/compliance/apps/sessions/local`) with the `updated_at.gte` filter and overlap the windows: set each run's bound a few minutes before the previous run's start time, then deduplicate the sessions on `id`.